Sales reps keep telling Oskar, an integrations developer, that Claude Cowork "sometimes can't reach the CRM." He has been collecting complaints in a spreadsheet with no way to tell how often calls fail or how slow they are.

OpenTelemetry monitoring for Claude Cowork (Team and Enterprise plans) streams an event for every tool call Claude makes, including calls through MCP, the open standard for connecting tools. Each event gives the tool name, whether it succeeded or failed, and its execution time. Finding the cause takes more. The tool's parameters, which for MCP tools include the MCP server and tool names, and the error message from a failed tool are present only when content capture includes tool details. An admin enables that through the `otlpContentCapture` device policy for sessions started from Claude Desktop. Those parameters may hold sensitive values.